Keeping the Accounting Email Listener running in the background, rather than in the foreground of a terminal, can be done with standard shell tools. For this Python script from the email-agent demo of the anthropics/claude-agent-sdk-demos repository, one option is to open a session with `screen -S email-listener`, start `python accounting_email_listener.py` inside it, and detach with Ctrl+A followed by D. The other option is a single command that sends output to `listener.log`, using `nohup`:

```bash
nohup python accounting_email_listener.py > listener.log 2>&1 &
```